Changing a Zoom account's settings, its locked settings or its webinar registration settings calls for update APIs that share one classic OAuth scope, which also includes the matching get APIs. Indicators settings appear under it only as get APIs, one current and one marked deprecated. Updating the account owner and uploading or deleting virtual background files complete its 11 APIs. The Zoom plugin in anthropics/knowledge-work-plugins names this scope `account:write:admin` and describes it as "View and manage account info".